**Comparison: updating an agent versus overriding it for one session**

Two mechanisms in Claude Managed Agents (beta) change how Claude is configured, and they differ in what they leave behind. Both build on the agent, a stored resource that bundles a model, system prompt, tools, MCP servers and skills. The agent is created once, and every session is started by referencing its ID. Because agents are versioned, a single persona and set of capabilities is easier to manage across a large number of sessions.

*Updating the agent* alters the stored resource. At creation the API gives the agent an `id` such as `agent_01HqR2k7vXbZ9mNpL3wYcT8f`, the marker `"type": "agent"`, timestamps, and a `version` of 1. Every update that changes the agent raises that version. This route suits a lasting correction, such as a rewritten persona for a documentation bot.

*Overriding for a session* affects that one session and leaves the agent unchanged. It suits a one-off trial, such as running a single job with a different tool list. The settings open to override are these five:

- `model`
- `system`
- `tools`
- `mcp_servers`
- `skills`

One rule of the override route causes surprises. A `model` override is a full replacement of the agent's `model` object, with no merging. Suppose the stored agent has this model setting:

```json
{"id": "claude-opus-5-6", "effort": "high"}
```

A session that overrides `model` with only an ID, for instance `claude-opus-5-5`, does not inherit the agent's `high` effort. To run at that level, the override's own `model` object has to contain it:

```json
{"id": "claude-opus-5-5", "effort": "high"}
```